The `/feature-dev` workflow of Anthropic's Feature Development Plugin has 7 phases, and its first four run in this order:

1. Phase 1: Discovery
2. Phase 2: Codebase Exploration
3. Phase 3: Clarifying Questions
4. Phase 4: Architecture Design

Their goals are, respectively, to understand what needs to be built, to understand relevant existing code and patterns, to fill in gaps and resolve all ambiguities, and to design multiple implementation approaches.